Six pieces of information about a credential vault are available to a Terraform configuration that looks the vault up with the Anthropic Terraform provider (public beta). Three concern time: `created_at`, `updated_at` and `archived_at`. The other three identify or describe the vault: `id`, `display_name` and `metadata`. All six are read-only attributes of the data source `anthropic_beta_vault`.

```hcl
data "anthropic_beta_vault" "credentials" {
  vault_id = "<unique identifier of the vault>"
}

output "vault_id" {
  value = data.anthropic_beta_vault.credentials.id
}
```